US-only inference on Claude Models on Google Cloud (Anthropic managed) is a per-request choice that costs 1.1x. It can't be arranged by editing the workspace, because geo settings there can be read but not changed. Any request that omits the choice runs with the default, `"global"`. To keep inference in the US, every call carries `"us"` in the `inference_geo` parameter:

```json
{ "inference_geo": "us" }
```